**Creating a sub-page or nested database in Notion**

To make a page inside another Notion page through the API, send `POST /pages` with a `page_id` parent. To make a database, send `POST /databases`. The block types that represent these objects are only read-only markers carrying a `{title}` payload, so the creation itself goes through those two endpoints. Anthropic's notion-api skill in claude-tag-plugins names the markers `child_page` for the page and `child_database` for the database.